One extra argument separates the Python and JavaScript transcript callbacks for Zoom RTMS in the partner-built Zoom plugin's quickstart (anthropics/knowledge-work-plugins): Python receives `size` in second position. JavaScript code passes a function of `(data, timestamp, metadata)`, while Python code defines one of `(data, size, timestamp, metadata)` and decodes with `data.decode('utf-8')`. Python also registers callbacks by decorating them on an `rtms.Client()`, using `@client.onJoinConfirm` for joins, `@client.onLeave` for departures and `@client.onTranscriptData` for transcripts.

```python
@client.onTranscriptData
def on_transcript(data, size, timestamp, metadata):
    text = data.decode('utf-8')
```

```javascript
client.onTranscriptData((data, timestamp, metadata) => {
  const text = data.toString('utf8');
});
```